For automated tests of a karaoke room booking site, a developer needs fake requests that imitate a browser coming back from the Claude login, one for a user who says yes and one for a user who says no.

Sign in with Claude is in beta, so these shapes can change. The callback is the redirect from `auth.claude.com` to the app's redirect URI. An approval brings a one-time `code`:

```text
https://app.example.com/claude/callback?code=AUTH_CODE&iss=https%3A%2F%2Fidentity.anthropic.com%2Fusers&state=RANDOM_STATE
```

A decline brings no code. It has `error=access_denied` and an `error_description` instead:

```text
https://app.example.com/claude/callback?error=access_denied&error_description=the+user+declined+the+request&iss=https%3A%2F%2Fidentity.anthropic.com%2Fusers&state=RANDOM_STATE
```

Decoded, that description reads `the user declined the request`. Both fixtures include `iss`, which names the sign-in's issuer, and `state`, the random value that the back end stored when the sign-in began. The handler checks those two parameters on every callback.